**Am I right that Cyera Agent Guardian works on our company's own material, such as our repos and the prompts our people write?**

Yes. Cyera's Claude Marketplace listing names three things Agent Guardian runs against: an organization's own repositories, its prompts and its workstations. That covers both items you mentioned and adds the machines people work on. Cyera gives a reason for this design. Because the product runs against what belongs to the organization, the listing says, protection is grounded in that organization's own data and access.